# Checklist before you share an Agent Skill

Run through these checks once the `SKILL.md` file of your Agent Skill (the file holding its instructions for Claude) seems finished. They follow the three marks of a good Skill: it is concise, well-structured, and tested with real usage, so that Claude can both discover it and apply it effectively.

**Concise.** Start from the premise that Claude is already very smart, and keep only context it lacks. Put three questions to every paragraph:

- Does Claude truly need this explained?
- Is it safe to assume Claude already has this information?
- Is the paragraph worth the tokens it costs?

**Well-structured.** Confirm that the `name` value in the YAML frontmatter passes every rule:

- It is no longer than 64 characters.
- It uses lowercase letters, numbers and hyphens, and nothing else.
- It has no XML tags.
- Neither reserved word, `anthropic` or `claude`, appears in it.

By these rules `testing-code` passes, while `Testing_Code` and `claude-tools` fail.

**Tested.** A Skill is an addition to a model, so how well it performs depends on the model underneath. List every model you intend to run it on, and try it with real requests on each. The thing to look for differs by model family:

| Model | Character | What to check |
|---|---|---|
| Claude Haiku | fast, economical | Is there enough guidance? |
| Claude Sonnet | balanced | Is the Skill clear and efficient? |
| Claude Opus | powerful reasoning | Does it avoid over-explaining? |

Instructions that suit Claude Opus perfectly might need more detail for Claude Haiku. When one Skill serves several models, aim for wording that works well with all of them.